Two numbers stand between a choir-scheduling app and keyless GitHub Actions deploys. The developer's Anthropic federation rule refers to `var.github_repository_id` and `var.github_repository_owner_id`, and he knows only the repository's name.

Both variables have to be declared and set, and both are strings containing numeric GitHub IDs. One GitHub CLI command returns them:

```sh
gh api repos/example-org/research-agents --jq '.id, .owner.id'
```

He swaps `example-org/research-agents` for his repository's full name. The first value printed is the repository's ID and belongs in `github_repository_id`. The second is the owner's ID and belongs in `github_repository_owner_id`. The Anthropic Terraform provider's `anthropic_federation_rule` then matches them against the `repository_id` and `repository_owner_id` claims in the workflow's token.